**We have a little script that catches dangerous shell commands. Can Claude Code run it before every command it tries?**

Yes, with a `PreToolUse` hook, which fires ahead of a tool call and can block that call. Put the script in your repository and reference it from the team's committed `.claude/settings.json`, using the matcher `Bash` so that it runs before every Bash tool call:

```json
{
  "hooks": {
    "PreToolUse": [
      {
        "matcher": "Bash",
        "hooks": [
          {
            "type": "command",
            "command": "\"${CLAUDE_PROJECT_DIR}\"/.claude/hooks/block-rm.sh"
          }
        ]
      }
    ]
  }
}
```

In this example the script is `.claude/hooks/block-rm.sh`. Because both the settings file and the script are in the repo, everyone who clones it gets the same hook.